With the stored certificate authority (CA) deleted from a Claude Enterprise MCP tunnel's cluster, setup has to run once more. Under Argo CD, a manual sync triggers it. Under plain Helm, make no more edits, fill in your recorded chart version and digest, and upgrade (the default install name is shown):

```bash
helm upgrade mcp-tunnel \
  oci://us-docker.pkg.dev/anthropic-public-registry/charts/tunnel:<chart-version>@<chart-digest> \
  -n mcp-tunnel -f values.yaml
```

Afterward, check `kubectl -n mcp-tunnel rollout status deployment/mcp-tunnel`. In the procedure for replacing a CA that setup created, this is the **Run setup** step.